Seven of the eight subagent templates in Anthropic's claude-code-setup plugin use the sonnet model; the remaining one is set to opus because its work needs complex reasoning. That subagent, a specialized Claude instance given Read, Write, Grep, Glob and Bash, plans framework or version migrations and carries them out incrementally. A very old framework version, deprecation warnings that point to coming breaking changes, or planned architectural refactoring leads the plugin's claude-automation-recommender skill to suggest it, under the name migration-helper.